**How plugin hooks arrive on an SSH host**

When Claude Code runs on a remote host for a Claude Desktop session over SSH, hooks that ship with a plugin can be present there as well. They travel with the plugin: Claude Desktop copies `hooks` directories to the host, staying within the limits that apply to plugin hooks. The plugins it transfers this way are those from the marketplaces that the organization allows.